**Where Claude can write files in Chat and Cowork**

Writes made by Claude's file tools during Chat conversations and Cowork tasks in Claude Desktop on Claude for Government stay within a bounded set of locations. A file can be saved in a folder that is attached, in the working folder of the session, or in memory. The only remaining destinations are the folders an organization has listed in **Allowed workspace folders**.